# What a rollup preview count means in TRES Finance

A rollup rule in TRES Finance claims the sub-transactions that match all of its filters. The `tres-rollup-review` skill in the TRES Finance plugin for Claude Code counts those matches with the `subTransactionRollupRulePreview` GraphQL query, and the number it gets back is narrower than a raw tally of all-time matches.

The preview answers a forward-looking question: what would this rule actually roll up on its next run? To answer it, the engine passes the date window through its own eligibility logic. Three groups fall out of the count as a result. The current incomplete period is left out, the unsynced/buffer tail is left out, and sub-transactions that have already been rolled up are left out.

Where the window's boundary falls depends on the rule's interval. Two rules that differ only in being `DAY` and `MONTH` can produce different counts on identical data, so the skill instructs Claude always to pass `$interval` with the candidate's value. The `startDate` and `endDate` variables are different: these `YYYY-MM-DD` values are optional, and dropping them gives the rule's full unbounded range.

The exclusion of rolled-up sub-transactions matters most in Mode B, the skill's standalone review, when the subject is an existing Active or Pending rule. A running rule has already rolled up its pool, so a rule that is doing its job shows only a few recent un-rolled sub-transactions. A low preview count is therefore no ground for calling it useless. The skill has Claude count the rule's past output as well:

```graphql
subTransaction(type_In: ["rollup","rollup_fee"], typeId: "<rule_id>") { totalCount }
```

Both figures are reported: how many new sub-transactions the rule currently matches, and how many rollups it has already produced.